**Three extra arguments connect a Python call to a private server**

Beyond the model, token limit and messages, reaching a private Model Context Protocol (MCP) server from Python takes a server entry holding its tunnel URL, an `mcp_toolset` tool naming that server, and the `mcp-client-2025-11-20` beta. With an MCP tunnel on Claude Platform (research preview), all three go to the Anthropic SDK's beta method, `client.beta.messages.create()`:

```python
client = anthropic.Anthropic()

reply = client.beta.messages.create(
    model="claude-opus-5-6",
    max_tokens=1000,
    betas=["mcp-client-2025-11-20"],
    mcp_servers=[
        {"type": "url", "url": "https://echo.YOUR_TUNNEL_DOMAIN_HERE/mcp", "name": "echo"}
    ],
    tools=[{"type": "mcp_toolset", "mcp_server_name": "echo"}],
    messages=[{"role": "user", "content": "Greet the team with the hello tool."}],
)
```